**Labeling data so Claude knows what type it is**

A block of data pasted into a prompt can carry its own label that tells Claude what kind of content it is. For a prompt requesting a one-page decision report on a 30% sales drop, the records can sit between `<sales_records>` and `</sales_records>`, and Claude gets context about the data type just from reading that name. Other descriptive labels work the same way, such as `<my_code>`, `<docs>` or `<athlete_information>`. All of these are custom XML tag names, chosen by the prompt's author to describe what each tag contains.